**The push notification tool**

The push notification tool was added in Claude Code 2.1.110 on April 15, 2026. It let Claude send push notifications to a mobile device. Two things had to be enabled for it to work: Remote Control, the feature used by Claude Code's mobile and web clients, and the config option labeled "Push when Claude decides". Enabling only one of them did not meet the condition.